**Decision guide: should a port keep odd behavior from the original?**

These questions follow the rulings in the run1-toml difference report from Anthropic's code-migration-kit-with-claude-code. The report compared Translation A (written to the kit's rulebook) with Translation B (a scratch baseline), both TypeScript ports of `encoder.py` from Python's toml 0.10.2.

**Is the behavior a bug in the original?** Reproduce it exactly. That was the ruling on the control-character bug in `_dump_str`. The final parity gate compares against the original, so a "corrected" port makes every control-character scenario differ, and that noise masks real translation errors. The correction was judged right on the merits, and its place is a flagged post-parity patch.

**Does the code look unreachable?** The report split its ruling. The `u`-prefix strip was genuinely dead, so deleting it was harmless and the verdict was "both defensible" against a too-blunt rule in rulebook section S0. The flatten loop in `TomlArraySeparatorEncoder.dump_list` (py:257-265) was a live subclass extension point. A subclass may legally override `dump_value` to return an array, which the Python loop consumes. A ported the loop 1:1, B removed it and foreclosed that behavior, and row 10 went "rulebook right".

**Does the original print something awkward for a missing value?** Keep the entry. For a None value in an inline table Python emits `k = "None"`, and A emitted `k = "null"`. B's `dumpInlineTable` silently dropped null and undefined entries while its documentation claimed to mirror Python, which skips None only in the scalar branch of `dump_sections`. Row 12 went "rulebook right". Both ports share the `"null"` versus `"None"` text divergence, which the report recommended declaring accepted as Amendment 7.